Behind a museum's audio-guide tool sit two callers of the Claude API: a Python script that uses the `anthropic` package to draft exhibit narration, and a cURL health check. The developer assumes one setting moves both to API version `2026-10-21`.

The method depends on how each caller makes its requests. The cURL check calls the API without an SDK, so it sends the version as a header:

```text
anthropic-version: 2026-10-21
```

The Python script switches by upgrading its SDK. An SDK's requests use the API version that was current when that SDK's major version was released, and for Python the first release on `2026-10-21` is `anthropic` 2.0.0.

On Amazon Bedrock, `2026-10-21` is available only for Claude 4.7 and later models, and calls to models numbered 4.6 or lower stay on their present version.